`skills/general/`, `skills/rest-api/`, `skills/meeting-sdk/`, `skills/video-sdk/`, `skills/webhooks/`, `skills/websockets/`, `skills/oauth/` and `skills/zoom-mcp/` make up the reference library of the Zoom plugin for Claude. They are the original Zoom product-specific references, which the plugin still keeps under `skills/`. The plugin's README calls them Deep References and describes them as supporting references, not the primary entry surface.